**Q: Is there a name for the setup where one part of my Claude pipeline makes something and another part checks it?**

Yes, that is the evaluator-optimizer, a common workflow pattern. A workflow is a series of calls to Claude that follows predetermined steps, and this pattern organizes those steps around two roles.

The Producer takes input and creates output. The Grader evaluates that output against criteria. In an app that turns a photo of a metal part into a 3D model, for example, the Producer is Claude modeling and rendering the part with the CadQuery library, and grading means checking the rendering against the photo. Rejected output goes back to the Producer with feedback.